**Decision guide: does the lastminute.com listing fit a trip planned in Claude?**

A traveler who plans trips in Claude can check the lastminute.com listing in the Claude marketplace against four questions. The listing's address is claude.com/marketplace/plugins/lastminute-com.

*What is being booked?* If the trip needs a flight, a hotel or both together, it falls within what the listing describes. Flights and hotels are offered separately, and the combination of the two is offered as a "dynamic package," which the listing explains as flight + hotel.

*Which steps of planning are involved?* The listing names three actions that happen directly through Claude: searching, comparing and booking. It says that these actions reach across a global network of airlines and hotel suppliers.

*Does the plan depend on current information and on narrowing the options?* According to the listing, the flight and hotel data available through Claude is real-time. For someone weighing several options, the listing claims instant price comparisons and flexible filters, along with intelligent recommendations, and it credits lastminute.com with powering the flight, dynamic package and hotel search.

*Which tool is named?* Anyone checking the integration's tools will find one entry in the listing's "Tools" list, `search_flights`. No other tool name appears there, even though the listing's description covers hotels and dynamic packages as well as flights.

A traveler whose answers match can use the "Add to Claude" link on the lastminute.com listing, which opens in a new tab.